`createStream` in the Claude PHP SDK accepts named parameters such as `model:`, `maxTokens:` and `messages:` starting with SDK v0.5.0. In v0.4.0 and earlier, the method took a single `$params` array, so a call written with named parameters throws `Unknown named parameter $model` on those versions. Upgrading the package resolves the error:

```bash
composer require "anthropic-ai/sdk"
```